Another application can use Claude Code's tools by connecting to Claude Code as a Model Context Protocol server. The connection runs over stdin and stdout, and the command that starts the server doesn't exit while no client is attached; it sits in the terminal waiting. Because the server hands over nothing but the tools, whoever builds the MCP client must add user confirmation for each tool call. The command that starts this stdio server is `claude mcp serve`.